**What goes in `data` when the PNG is a local file? The path? A Buffer?**

It takes a base64 string of the file's bytes. Read the file with `fs`, convert it, and send it to the Claude API in a base64 image source using the TypeScript SDK:

```typescript
import fs from "fs";

const imageData = fs.readFileSync("image.png").toString("base64");

const response = await client.messages.create({
  model: "claude-opus-5-6",
  max_tokens: 16000,
  messages: [
    {
      role: "user",
      content: [
        {
          type: "image",
          source: { type: "base64", media_type: "image/png", data: imageData },
        },
        { type: "text", text: "What's in this image?" },
      ],
    },
  ],
});
```

One warning for ES modules: `__dirname` is undefined there and throws a `ReferenceError`. A bare relative path like the one above reads from the current working directory.